**Questions and answers: attending Code with Claude London: Extended (20 May 2026)**

*Why did Anthropic hold an extra day?*
Anthropic said that interest in attending its Code with Claude event in person far exceeded its expectations. It added Extended as a second day to open the event experience to more people.

*What did a ticket cost?*
In-person attendance was free. The constraint was capacity, because space was limited.

*Who received invitations?*
Given how heavily in-person places at Code with Claude were requested, Anthropic made Extended invites to existing applicants.

*Could people follow along remotely?*
They could not watch live, since Anthropic stated that Extended would not be livestreamed. It said the sessions would be recorded and made publicly available once the event was over.

*How was the day framed?*
After check-in and breakfast, the schedule began with a community general session on the Founder stage from Boris Cherny, Head of Claude Code at Anthropic, and it finished with a closing reception. Demos and office hours were available throughout the day. Demos were drop-in, while office hours had to be booked beforehand.

*What did the workshops offer?*
Anthropic described them as the same hands-on sessions it uses to train its own technical staff, adapted for the attendees. Participants were to ship a first managed agent, give it memory, write evals (evaluations) that move the score, compose multi-agent systems, and finally test all of it in a live agent battle.